# Review notes: four draft statements about PHI in Claude Desktop on 3P

Claude Desktop on third-party (3P) runs the desktop app against an inference provider chosen by the organization. Each draft sentence below about protected health information (PHI) is too broad, and each note gives the correction.

**Draft: "On Amazon Bedrock or Google Cloud's Agent Platform, prompts reach only the cloud provider."**
One recipient is missing. On these providers, user data, prompts, and completions are transmitted to the cloud service provider and also to any remote MCP (Model Context Protocol) servers the organization has chosen to configure. On Google Cloud's Agent Platform, turning on data sharing for a model additionally opens that model's prompts and responses to Anthropic.

**Draft: "Data sharing on Google Cloud's Agent Platform is always optional."**
Certain models require it. Claude Opus 5.6 is an example: data sharing is required unless the organization's Google Cloud project is approved to use the model with zero data retention.

**Draft: "Enabling the HIPAA configuration makes Code and Cowork on Microsoft Foundry suitable for PHI."**
Neither Claude Code nor Cowork through Microsoft Foundry is a HIPAA Eligible Service, whether or not that configuration is enabled. The sentence should tell users to leave PHI out of Code and Cowork sessions that use Microsoft Foundry.

**Draft: "On Microsoft Foundry, a quick message from the home screen is exempt from the Cowork rule."**
Home-screen messages are included in the rule. Unified Claude, the experience that combines chats and longer tasks, is on by default and starts a task for every such message. Because each task is a Cowork session, PHI has to stay out of home-screen messages as well.